**Create User Profile on Claude Platform on AWS: URL**

Create User Profile, which registers a platform's end customer and returns a profile ID, has its own host on Claude Platform on AWS, with the AWS region in the hostname:

```
https://aws-external-anthropic.$AWS_REGION.api.aws/v1/user_profiles
```

The JSON body is the same one sent to api.anthropic.com, with `external_user_details`, `metadata` and `name`, and so is the `anthropic-version: 2026-10-21` header. Authentication differs: the AWS call is signed with AWS SigV4 credentials.